**Four mistaken beliefs about geography in Claude Managed Agents**

*"An agent's inference geography is fixed for every session."* Setting `inference_geo` in an agent's model configuration does pin the geography that serves model requests for sessions running that agent. The pin can still be overridden for an individual session when that session is created. The parameter is supported on Claude 4.6 and later models.

*"An agent with no pin always runs globally."* An unpinned agent follows the workspace's default inference geo, and it does so on each request. If the workspace default is `"us"`, the agent's model requests use `"us"`.

*"Pinning the agent also decides where data is stored."* Storage is governed by a separate setting called workspace geo. It determines where data sits at rest and where endpoint processing, such as image transcoding and code execution, happens. It is configured per workspace in the Claude Console, and Managed Agents respects it. Claude Platform on AWS is an exception to the configuration step: workspace geo cannot be configured there, and Managed Agents sessions on that platform run with workspace geo `"us"`.

*"A self-hosted sandbox keeps everything on my own infrastructure."* With self-hosted sandboxes, tool execution and the sandbox filesystem do stay on infrastructure that you control. Memory stores attached to the session are treated differently. Anthropic continues to store their contents, and those contents are copied into your sandbox for the session. The geography of model requests is still decided by the session override, the agent's pin or the workspace default.